`mcp_tool_listing` blocks appeared in Claude API responses on September 22, 2026, as part of a beta that needs two headers: `inline-tools-2026-09-15` and the MCP connector's `mcp-client-2026-09-15`. A response uses this block to record the tool list fetched from each MCP server. The block also has an effect on requests: when you send it back, it pins that list.